**Which domains does a company firewall open for the Claude desktop app?**

A network team that filters outbound traffic needs to know where Claude Desktop gets its code and user content: both come from Anthropic CDN hosts. Four domains are allowed as the bare name and as a wildcard, and two more as wildcards only:

```text
anthropic.com    *.anthropic.com
claude.ai        *.claude.ai
claude.com       *.claude.com
claude.app       *.claude.app
*.claudeusercontent.com
*.claudemcpcontent.com
```

These ten entries make up the wildcard version of Claude Desktop's network access requirements. The hCaptcha and Cloudflare hosts for browser checks are added on top.